**How do I make a Claude Code hook add instructions whenever the session lands on any Opus model?**

Use PostModelSwitch (v2.1.251 or later) with a regular expression matcher. Its matcher follows the PreModelSwitch rules, accepting an exact name, a `|`-separated list, or a regular expression, and Claude Code tests it against the canonical name of the model the session switched to. The pattern `.*opus.*` catches every Opus model:

```json
{
  "hooks": {
    "PostModelSwitch": [
      {
        "matcher": ".*opus.*",
        "hooks": [
          {
            "type": "command",
            "command": "echo 'On Opus, delegate implementation work to subagents and keep this conversation for planning and review.'"
          }
        ]
      }
    ]
  }
}
```

To test it, run `/model opus` from a Sonnet session, then ask Claude what guidance it has about the current model.